Claude Code has access to a set of generic, flexible tools. Claude Academy's course on Claude with Google Cloud's Vertex AI describes them as follows:

- `bash` runs commands.
- `glob` finds files.
- `grep` searches file contents.
- `LS` lists files.
- `read` reads a file.
- `write` creates a file.
- `edit` edits a file.
- `webfetch` fetches a URL.

The course presents this tool set as a demonstration of giving an agent reasonably abstract tools.